**Hands-on exercise: one admin session from a Windows PC**

This exercise is for someone with the admin role in a Claude Console organization who uses Windows. The goal is to obtain an `org:admin` access token with the `ant` CLI and leave the shell usable afterwards.

**Part 1: install.** Open a shell in Windows Subsystem for Linux (WSL) and run the curl installer, which also serves macOS and Linux:

```bash
curl -fsSL https://platform.claude.com/install/ant.sh | sh
ant --version
```

Compare the printed version with the newest entry at https://github.com/anthropics/anthropic-cli/releases. A classmate on macOS could install with `brew install anthropics/tap/ant` instead.

**Part 2: sign in.** Dedicate this shell to administration, because the next commands modify environment variables. They list your profiles, clear the API key variable, sign in under a separate profile and export the token:

```bash
ant profile list
unset ANTHROPIC_API_KEY
ant auth login --profile admin --admin
export ANTHROPIC_AUTH_TOKEN=$(ant auth print-credentials \
  --profile admin --access-token)
```

Write down which profile had the asterisk in the first output. The sign-in makes `admin` the active profile in your other shells as well.

**Part 3: run your code.** Start it inside WSL. You signed in there, so that is where the code finds the sign-in.

**Part 4: restore.** Reactivate your earlier profile, such as with `ant profile activate default`. If you had no other profile, run `ant auth logout --all`, which revokes the tokens and removes every profile and credential. To go on working in this shell, run `unset ANTHROPIC_AUTH_TOKEN` and, if you use an API key, set `ANTHROPIC_API_KEY` once more. Closing the shell reverses both variable changes.